A graduate student has spent ten minutes hunting for a secret key to paste somewhere so her texts will reach her coding assistant. She assumes every messaging integration needs one.

The iMessage channel plugin for Claude Code (`imessage@claude-plugins-official`) does not. It has no token to save and no `.env` file, because it reads the Messages database on her Mac, `~/Library/Messages/chat.db`, directly.

Her setup at the operating-system level comes down to two things. The first is Full Disk Access, the macOS permission the server needs to read `chat.db`. The second is a one-time Automation prompt that appears when the server first sends a message. The plugin's `/imessage:configure` skill can check the first, but it cannot check the Automation prompt, so its status report says nothing about that permission.